A reminder script that messages owners of "unattested" security controls could reach the wrong people if it trusts empty values from the Security posture endpoint of Claude Platform's Compliance API. Not every attestation is included in what the endpoint returns. Controls whose `status` is `not_evaluated`, `not_applicable` or `descriptive` never carry one in the response at all. The script should treat a `null` in the `attestation` field as "none shown" rather than "nobody attested".